A trade show left an agricultural-equipment dealer's sales lead with a backlog of new leads, several with no owner, plus a long list of existing accounts he has never ranked and a major customer he suspects could buy more.

Five skills in Anthropic's Sales plugin, in the GitHub repository anthropics/knowledge-work-plugins, address leads and books of accounts. `lead-triage` scores an inbound lead or ranks a lead backlog against the ICP (ideal customer profile) and recommends next actions. `route-lead` decides who owns an unrouted lead or opportunity and drafts the handoff notes. `account-tiering` scores and tiers a list of accounts, or a whole book, by fit and engagement. For the major customer, `account-plan` builds or refreshes a strategic account plan and syncs key fields to the CRM, while `expansion-whitespace` finds expansion plays, with evidence and the opportunities to create.